**Decision guide: should an organization sign up for the enterprise-managed auth beta?**

Anthropic runs a waitlist on claude.com for a beta feature called enterprise-managed auth. Four questions show whether the feature matches what an organization wants.

1. **Which kind of Claude account does the organization hold?** Anthropic describes enterprise-managed auth for Team accounts and Enterprise accounts.
2. **What does the organization want to provision?** The feature covers MCP connectors, where MCP is short for Model Context Protocol.
3. **How widely should the connectors be provisioned, and by what route?** With enterprise-managed auth, they are provisioned for the whole account, and the route is the organization's identity provider, abbreviated IdP.
4. **Is a beta acceptable?** Enterprise-managed auth is at the beta stage, so an organization that signs up is joining a beta.

Consider a company with a Claude Team account that wants its IdP to handle MCP connector provisioning for the entire account. Its account type, its goal and its preferred route all fit Anthropic's description. A company on an Enterprise account with the same goal fits equally well.

For either company, the next step is to fill out the waitlist form at https://claude.com/form/ema-waitlist, which is how organizations join the beta.